# Change request: move the MCP tunnel to a new release (Argo CD older than 3.1)

**System.** Claude Enterprise MCP tunnel on Kubernetes, managed by an Argo CD Application.

**Goal.** Roll a new release and edited values out to the running tunnel stack with as few interrupted calls as possible. Argo CD is one of four supported routes for applying a change, alongside Helm, `kubectl apply` (including Kustomize) and Docker Compose.

**Prerequisite.** Because this is a new release rather than a plain edit, work begins with the upgrade procedure, which verifies and prepares the release. The chart is not set in the Application until that procedure's checks pass.

**Plan.**

1. Edit the values in the Application.
2. Copy the verified chart to a registry that the team controls and that has immutable tags. Set the chart's exact version in the Application.
3. Start a manual sync.
4. Watch the rollout and list the pods:

```bash
kubectl -n mcp-tunnel rollout status deployment/mcp-tunnel
kubectl -n mcp-tunnel get pods -l app.kubernetes.io/component=gateway
```

**Version note.** Step 2 applies to Argo CD versions before 3.1. On Argo CD 3.1 or later, the step is to put the chart's digest in `targetRevision`.

**Expected effect on calls.** Each tunnel client that is stopping refuses new requests, and its open calls get up to 60 seconds to end. Helm upgrade options exist for giving open calls more time, and Argo CD installs follow the Helm instructions where Argo CD has none of its own.